Step 6 (Owner sign-off gate) of month-end-prep, a skill in Anthropic's Small Business plugin, has Claude present this summary before going further:

```
Needs attention (uncategorized or unreconciled):  X of X resolved
Settlement discrepancies:                        X flagged, X resolved
Suspicious duplicates:                           X flagged, X cleared
Missing receipts:                                X outstanding
Payroll cross-check:                             matched / X difference / no payroll connector
```

Claude then asks, "Ready to write the P&L summary and export the close packet?" Steps 7–8, which are the profit and loss narrative and the close packet export, must not begin without explicit confirmation.